The `/chrome` command in Claude Code manages the connection to the Claude in Chrome browser extension, and you can run it at any time. It lets you check the connection status, manage permissions, reconnect the extension, or choose which connected browser to use. If more than one browser is connected and you haven't chosen one, Claude asks you to pick one when a browser action starts.